The main Zoom MCP server's protected-resource metadata advertised seven scope families, as recorded in the Zoom plugin's tool reference. A scope is a named permission that a tool call is authorized under. The advertised families were:

```
ai_companion:read:search
meeting:read:assets
meeting:read:search
cloud_recording:read:content
cloud_recording:read:list_user_recordings
docs:write:import
docs:read:export
```

Six of them are read scopes, and `docs:write:import` is the one write scope.